A head of research keeps sending drafts back because they open with phrases like "strong growth" and repeat background that clients already know. She wants a short rule set for her team's earnings notes. The earnings-analysis skill in Anthropic's earnings-reviewer plugin, published in the financial-services repository, has four writing-style rules for its earnings update reports.

The first is to lead with numbers: write "Revenue grew 15% to $1.2B" and not "Strong revenue growth". The second is to use "vs." and not "versus". The third is to be direct and concise. The fourth is to focus on what is new. Her two complaints map onto the first and the fourth: the vague opening is replaced by the growth rate and the dollar figure, and the recap of old background gives way to what changed in the quarter.